**Pre-launch checklist for a containerized Claude Code or Agent SDK agent that uses traffic forwarding**

Traffic forwarding means that a TLS-terminating proxy decrypts the agent's HTTPS requests, modifies them and re-encrypts them. Confirm each item before launch.

**Network**

- [ ] The proxy runs outside the agent's container.
- [ ] The agent's trust store contains the proxy's CA certificate.
- [ ] `HTTP_PROXY` and `HTTPS_PROXY` route traffic through the proxy.
- [ ] Tools that ignore those variables are covered, either by proxychains intercepting their network calls or by iptables redirecting outbound traffic to a transparent proxy. Neither replaces the TLS-terminating proxy or the trusted CA certificate, since they only get traffic to the proxy.
- [ ] The iptables redirect targets a transparent proxy, such as Squid or mitmproxy in transparent mode. It intercepts at the network level, handles raw redirected TCP connections and needs no client configuration. A regular proxy requires clients to connect explicitly and speak HTTP CONNECT or SOCKS.

**Files**

- [ ] API keys, database passwords and secrets in `.env` and `.env.local` are excluded or sanitized before mounting.
- [ ] So are package registry tokens (`.npmrc`, `.pypirc`), GCP service account keys (`*-service-account.json`) and private keys (`*.pem`, `*.key`).
- [ ] Ephemeral work uses `tmpfs` mounts, which live only in memory and are cleared when the container stops:

```bash
docker run \
  --read-only \
  --tmpfs /tmp:rw,noexec,nosuid,size=100m \
  --tmpfs /workspace:rw,noexec,size=500m \
  agent-image
```

- [ ] Output that must fully persist is written to a dedicated volume kept apart from sensitive directories.